**Q: My understanding is that the corporate-legal setup treats a legal aid clinic differently from a government office, even though they share one menu option. Is that so?**

Yes. The cold-start interview skill of the corporate-legal plugin, in Anthropic's anthropics/claude-for-legal repository, lists "Government / legal aid / clinic" as one practice setting, but its branching notes separate them. Legal aid and clinic users are routed toward a supervision-model framing: who supervises, and when a matter goes up to the supervising attorney. For government users, the escalation question is adapted to the approval chain inside the agency or office. In-house, midsize and large-firm users get the standard escalation chain question in Part 1, the company profile stage.